Aisha's document-archiving service logs only status numbers. This morning the log shows "400" beside several attempts to remove files from the Claude API, and she cannot tell what went wrong.

Her service calls Delete File, the Files API endpoint `DELETE /v1/files/{file_id}` in the beta reference. That endpoint reports its specific error code inside the response body, at `error.details.error_code`: the `error_code` field, within `details`, within `error`. Codes such as `cmek_key_disabled` and `organization_on_hold` show up there. Both of those carry HTTP status 400, as do `claude_code_key_creator_not_member` and `cmek_key_network_blocked`, which explains why her log looks the same for different causes.

Aisha updates the service to parse the JSON body of a failed delete and record `error.details.error_code` next to the status. She keeps a fallback branch, because general HTTP errors can also come back from any method.